"Security posture" and "Security Center" are two labels for one destination in claude.ai Organization settings. The first is the text of the sidebar item, and the second is the heading shown on the page that the sidebar item opens. That page compares the organization's Claude settings with Anthropic's recommended security controls and reports on them without changing them.